Priya, a data analyst, copies a teammate's settings for a remote reporting tool and tries to sign in from her terminal. Claude Code prints an error and the sign-in never starts.

The tool is a remote MCP server, a service whose tools Claude Code calls, and it uses an OAuth sign-in. Claude Code refuses to start that sign-in when the server's configured `url` doesn't parse as a URL. Running `claude mcp login <name>` in the shell prints the refusal this way, unless Claude Code has a more specific configuration problem to report for the server:

```text
Couldn't complete authentication for "<name>": This server's URL is missing or not a valid URL, so sign-in can't start. Fix the URL in its MCP config (or set the environment variable it uses) and try again.
```

Priya corrects the `url` in the server's configuration and runs the sign-in again.